**How to set up Clinical Trial Forecast for personal use**

These steps prepare Claude Science to run Clinical Trial Forecast, Anthropic's skill for estimating whether a registered trial will meet its goal.

**Upload the skill.** In Claude Science, open Settings > Skills > Add skill > Upload a skill, and choose `clinical-trial-forecast-<version>.zip` from the releases of the anthropics/life-sciences repository. For an organization, an admin uploads the same zip in claude.ai under Organization settings > Plugins & skills > Upload a skill, and the Skills switch on the Policy tab must be on.

**Create the run folder.** ClinicalTrials.gov records go in `uploads/records/`, documents go in `uploads/docs/`, and results are written under `outputs/`.

```
mkdir -p ~/trial-forecast/uploads/records ~/trial-forecast/uploads/docs ~/trial-forecast/outputs
```

**Make a project.** Create one in Claude Science and paste the following into its custom instructions. A helper here is a sub-agent, and it recognizes its role from the opening words of its first message.

```
This project runs the clinical-trial-forecast skill.
If your first message begins "HOW THIS STEP IS RUN HERE", you are a helper (a sub-agent): do what that message says and skip the rest of this note.
- Every helper the skill's workflow script hands you is done by a sub-agent, never by you. Treat the loop in SKILL.md part B, step 6, as the task itself.
- Sub-agents reach files by absolute path only.
- Stop only processes you started, by their PID. Never use pkill -f or killall.
- Do not ask me questions. Go straight through the skill's phases.
```

**Handle the access prompts.** Once a run is under way and the app asks for the run folder, choose Read & write. The skill's README advises staying nearby for the first few minutes and refusing any other folder or website that you did not expect, because a files-only run needs neither.